Five plans qualified for access on April 14, 2026: Pro, Max, Ultra, Team and Enterprise. The further condition was having Claude Code on the web enabled. Users who met both requirements had two entry points, the site claude.ai/code and the `/schedule` command in the CLI, for creating their first automation with routines in Claude Code, which Anthropic released that day in research preview.